Unsigned text inside an uploaded file can serve as a reason to raise an alert, but it does not prove the file's classification. That limit applies to the Microsoft Purview sensitivity labels that the Claude Compliance API reports for chat files, since those label values come from such text. They are returned in the `purview_sensitivity_labels` field of the `FileRetrieveResponse` object.